**Incognito chats in the new Claude experience**

Incognito chats still work in the new Claude experience that merges Claude Cowork and chat, with two restrictions: Claude can't create files in them, and it can't run code in them. This is a current limitation. The new experience is rolling out in stages on Pro, Max, and Ultra plans, and it is available on Team and Enterprise plans where Chat and Cowork unified is turned on.